**I assumed Claude Code's Chrome automation runs headless in the background and gets past CAPTCHAs by itself. Is that right?**

Both assumptions are off. With the Claude in Chrome extension connected to Claude Code, browser actions take place in a visible Chrome window in real time, so you can watch the task as Claude carries it out.

Login pages and CAPTCHAs are handed back to you. On reaching either one, Claude pauses and asks you to handle it manually. Expect to be nearby for tasks that might hit those screens. You can reduce login interruptions by signing in ahead of time, because Claude shares your browser's login state and can access sites where you're already signed in.